**Each of my sessions works on a different repo and input file. On cloud I listed them as resources and they appeared. What replaces that in a self-hosted Claude Managed Agents setup?**

Session metadata plus your own orchestration code. Mounting `file` and `github_repository` resources into the container is something Anthropic does only for `cloud` environments. In a `self_hosted` environment the container is yours, so putting content into it is your job.

Record a pointer to what the session needs, such as a repository URL or a file location, through `sessions.create(metadata={...})` in the Python SDK. Your orchestrator, meaning whatever code prepares the sandbox, reads that pointer and clones the repository or fetches the file before it dispatches the work.